After a Model Context Protocol (MCP) client sends `subscriptions/listen` under specification version 2026-07-28, nothing may arrive on the new subscription until the server has acknowledged it. The acknowledgment MUST come first, and earlier notifications on that subscription MUST NOT be sent. A stdio client can still see other traffic while it waits: all subscriptions use one channel there, the rule holds per subscription ID and not per channel, and other subscriptions' messages MAY come in between. The opening message, which has the ID in `_meta` under `io.modelcontextprotocol/subscriptionId`, is `notifications/subscriptions/acknowledged`.